Can a school cafeteria's supply app receive Claude's reply as a stream and still end up with a typed object? Its developer thought so, and had written `client.messages.parse(..., output_format=Order, stream=True)`, where `Order` is a Pydantic model describing a purchase. That flag never streamed anything, and version 1.x of the `anthropic` Python SDK removed the `stream` argument from both `messages.parse()` and `beta.messages.parse()`.

The tool for this job is the streaming helper, `client.messages.stream()`. It supports the same structured-output types as `parse()`, so the `Order` class carries over untouched:

```python
with client.messages.stream(..., output_format=Order) as stream:
    message = stream.get_final_message()
if message.stop_reason != "end_turn":
    raise RuntimeError(f"No structured output: {message.stop_reason}")
order = message.parsed_output
```

Pass the class itself. In 1.x, a raw dict given as `output_format` to this helper raises `TypeError`.